**Executor/advisor versus orchestrator/workers with Claude: what's the quickest way to tell which one a design uses?**

Look at what crosses from one model to another. If the thing handed off is a hard decision, the design is executor-advisor: an executor escalates that decision to an advisor. If the thing handed off is bulk work, the design is orchestrator-worker: an orchestrator delegates it to lower-cost workers.

Take a data-cleanup agent as an example. A version that asks another model how to resolve one ambiguous record is passing a hard decision to an advisor. A version that farms out thousands of rows to cheaper models is passing bulk work to workers. These are the two common multimodel patterns for Claude, and the handoff is what separates them.